Sometimes a developer wants to fill the Claude prompt cache without having the model write a reply. The beta Messages API supports this through an ordinary request to `POST /v1/messages`, with one body parameter set to the lowest number it accepts. That parameter is `max_tokens`, the cap on generated tokens, and the setting that populates the cache while skipping the response is `0`.

```json
{
  "max_tokens": 0,
  "messages": [{"role": "user", "content": "Hello, Claude"}]
}
```